Rafael maintains a scheduling bot for a physiotherapy practice. His server already runs the function that Claude asked for, and the output sits in a variable. For now he prints that raw output to the receptionist, who wants a readable sentence instead.

What remains is the final step of the tool use workflow with Claude on Amazon Bedrock. Each tool's output is formatted as a tool result part. Rafael packages all of those parts into one user message, then sends Claude the entire conversation history along with the original tool schemas, the descriptions of the tools from the first request. In Python, with the helper functions from Claude Academy's Amazon Bedrock course, this takes two lines:

```python
add_user_message(messages, run_tools(parts))
text, parts = chat(messages, tools=[get_current_datetime_schema])
```

Claude then receives the results and can write a complete response for the receptionist.